A game designer named Tomás sends Claude one long prompt that requests a character roster plus a separate trait sheet per character, all as JSON. His script grabs everything from the first `{` to the last `}`, and the parser rejects the result because several objects sit inside that span.

The Claude Cookbook recipe "Prompting Claude for JSON mode" (March 3, 2024) addresses this case: for long, complicated prompts with multiple JSON outputs, tell Claude to place each JSON item inside XML tags that the prompt names. The recipe's own prompt says "Put this dictionary in <athlete_sports> tags" and "Put each of these additional dictionaries in separate <athlete_name> tags."

Tomás can ask for a `<roster>` tag around the main dictionary and a `<traits>` tag around each sheet, then collect them with a regular expression. The tag technique works on every Claude model.